A bid/no-bid recommendation that skipped a check and keeps quiet about it looks as confident as one that checked everything. Preventing that failure requires the recommendation to name whatever it was unable to check, such as manufacturability when there is no capability profile. For this requirement, the `customer-inquiry-intake` skill in Claude for Manufacturing points from its bid/no-bid reference to `../../../shared/absent-is-not-zero.md`, the plugin's shared file `shared/absent-is-not-zero.md`.